**Fixed for one turn, broken on the next**

A bakery's wholesale ordering bot hit `must leave the wait tool available after its last message` because a `tool_removal` block had withdrawn the wait tool. The developer appended this message, the request succeeded, and the error returned one turn later:

```json
{
  "role": "system",
  "content": [
    {
      "type": "tool_addition",
      "tool": { "type": "tool_reference", "name": "wait" }
    }
  ]
}
```

The bot rebuilt `messages` each turn from user and assistant messages only, so the repair vanished. For async tools on the Claude Messages API, how this block is sent depends on whether the conversation uses a message thread. Without a thread, as here, the `system` message must stay in `messages` on later requests too. On a message thread, the block goes in the continue request that sends the result. The wait tool also keeps its entry in `tools`.